**Does Claude Mythos Preview take `budget_tokens`, or is it adaptive only?**

It takes both. Claude Mythos Preview (`claude-mythos-preview`) accepts extended thinking, which is thinking type `"enabled"` with a fixed `budget_tokens`, and it also supports adaptive thinking and effort. In the per-model support listing, extended thinking is a plain "Yes" for Claude Mythos Preview, whereas Claude Opus 4.6 and Claude Sonnet 4.6 are marked "Yes, deprecated." Bear in mind that extended thinking as a feature is deprecated and is meant for models where adaptive thinking isn't available, and Claude Mythos Preview does have adaptive thinking.